Two administrators at a media company edited the team-to-configuration mapping for Claude Code on the same afternoon. Diego wants to reconstruct which version of the mapping each edit started from, and comparing clock times feels unreliable.

The Claude Compliance API labels the versions. Each `org_claude_code_managed_settings_assignments_updated` activity records that the group-based managed-settings assignment list, the ranked mapping of user groups to settings profiles, was replaced. Two fields identify the list's version tags: `previous_list_etag` is the tag immediately before the change, and `current_list_etag` is the tag immediately after it.

Diego filters `GET /v1/compliance/activities` by that type and compares the records. Where one record's `current_list_etag` equals another's `previous_list_etag`, the second change replaced the version that the first produced. Both fields are optional strings that may be null, so some records may not link up.